A theater's seating assistant begins answering `529` whenever the box-office app creates something new, although viewing old conversations still works. The developer's instinct is to add a retry loop and go to lunch.

On a Docker Compose deployment of self-hosted Claude Managed Agents, `529` errors on requests that write data call for an immediate look at Docker's disk. On Linux, one way is:

```bash
df -h
```

The urgency comes from shared storage: session volumes and the database sit on that same disk. Once it's full, PostgreSQL can stop within minutes, and reads fail as well. A full disk means freeing space and restarting the database. If there's still room, a retry is the right response, since the server might simply be under load.